The developer of a knitting-pattern assistant approximates monthly Claude spend with napkin arithmetic, worried that fetching real figures repeatedly would itself run up token charges.

That worry is unfounded. Requests to the Usage and Cost Analytics API (`GET /v1/organizations/analytics/usage` and `GET /v1/organizations/analytics/cost`) read reports. No model is called and no tokens are consumed, so measuring is preferred over estimating whenever access allows it.

Access is the real condition. The API needs a credential, and which one depends on the organization type and platform. Individual accounts have none. If the knitting assistant runs on an individual account, the fallback is to estimate from the request-building code: the size of the system prompt and tool schemas, how deep the loop goes, how long responses run, and which model is called.